**Settings > Usage** (claude.ai/settings/usage) is where a Claude user checks current usage, which is helpful when Claude Cowork's multi-step tasks are reaching limits quickly. Two habits reduce how much Cowork uses: grouping related work into one task, and starting a new conversation for unrelated work. These steps apply to the legacy Cowork setup, in which **Chat** and **Cowork** appear as separate options in the message box.